An event-driven attach/detach flow is the rendering pattern that the Zoom plugin's Video SDK runbook calls for when showing participant video in the Zoom Video SDK. The app attaches and detaches video in response to events, and it has to handle users joining, users leaving and changes in a peer's video state. The runbook, part of the partner-built Zoom plugin in Anthropic's `knowledge-work-plugins` repository, states the warning directly: "Do not assume remote video auto-renders."